To run a command under Anthropic Sandbox Runtime (srt) with a settings file kept somewhere other than the usual location, pass that file's path with the `--settings` flag, as in `srt --settings /path/to/srt-settings.json <command>`. When the flag is left off, srt falls back to the place where it looks for its configuration by default, a file in the home directory named `~/.srt-settings.json`.